Moving a tagged Claude Enterprise chat into a project makes its tags vanish from Compliance API responses, and the project's tags do not take their place. Taking the chat back out restores the chat's own values. Deletion, signaled by a populated `deleted_at`, has the same emptying effect, as does an organization's ineligibility for tags. In cases like these, just as for an untagged chat, `tags` is the empty object `{}` and not `null`.